**Q: Our traffic goes through LiteLLM. Will Claude Code work behind it?**

Yes, with one condition. Claude Code supports corporate proxy configurations, LiteLLM being one example, as long as the proxy supports the Anthropic API spec. Confirm that your proxy meets that requirement, then follow the proxy configuration instructions in the Claude Docs to set Claude Code up.

If you have trouble after setup, look at ports early on. Common issues with Claude Code behind a corporate proxy arise from port restrictions in restricted environments, so check whether your network blocks the ports that the setup depends on.